**Curious reader:** Does running Managed Agents self-hosted change anything about how budgeted sessions are classed for data handling?

**Answer:** It matters for one exception. Claude Managed Agents session budgets (beta) are not eligible for zero data retention (ZDR), except for self-hosted Managed Agents under Legacy ZDR. Sessions are stateful resources, and their transcripts persist until you delete them.

HIPAA has no matching exception: session budgets are not eligible, and that status applies to all Managed Agents sub-features. This data handling covers three endpoints:

- `/v1/agents`
- `/v1/sessions`
- `/v1/environments`

Outside the self-hosted Legacy ZDR case, then, a budgeted session is eligible for neither ZDR nor HIPAA.